Promoting a colleague known only by email address is a two-step job in Python with the Claude Admin API. First, walk the member list, which exposes `id`, `email` and `role`, to find the matching `user_...` ID. Then hand that ID and the new organization role to the update method, and confirm the change from the `role` on the returned user. In a Claude Console organization, export an access token as `ANTHROPIC_AUTH_TOKEN` and unset `ANTHROPIC_API_KEY` beforehand. The methods are `client.organization.users.list` and `client.organization.users.update`.

```python
client = anthropic.Anthropic()

for user in client.organization.users.list(limit=10):
    if user.email == "user@example.com":
        updated = client.organization.users.update(user.id, role="developer")
        print(f"{updated.id}: {updated.role}")
```